`cache_creation_input_tokens` and `cache_read_input_tokens` report prompt caching activity in the Claude API. Both stay at 0 while a conversation is below the minimum cacheable prompt length, even when `cache_control` is set. A short test containing a few brief turns and a mid-conversation system message (a `role: "system"` entry in `messages`) falls under that minimum, so the two counts show zeros until the conversation grows.